A clinic's operations manager has two jobs ahead: persuading colleagues that a new booking flow is worth pursuing, and later having it built for real use. She asks which Anthropic tool fits which job.

Nate Parrott, the product designer who built Claude Design, draws the line by stage. For shipping production software, meaning the version that goes into real use, he advises sticking with Claude Code, because Claude Code is for coding. Claude Design is for the other parts of design work, and he names three: early ideation, collaboration, and getting buy-in on a direction before anyone commits to building it. On that advice, the manager would use Claude Design to explore the booking flow and show it to colleagues while the direction is still open. Once the decision to build is made, the production work belongs in Claude Code.